The logs of a music-licensing app show a 400 each time it opens a Claude Managed Agents session with a new option meant to let the agent chat while rights searches run. The developer assumes a typo and keeps rereading the request.

The response says more. When `error.details.error_code` is `async_tools_unsupported`, the session asked for async tools (`async_tools={"type": "enabled"}`) and can't have them, for one of three reasons: a model doesn't support them, they aren't offered to the caller, or they aren't offered for the session's configuration.

The remedy is to create the session again without the field, as in this Python SDK call:

```python
session = client.beta.sessions.create(
    agent=AGENT_ID,
    environment_id=ENVIRONMENT_ID,
)
```

Omitting it equals `{"type": "disabled"}`, whereas sending `null` returns another 400. The user should be told, because this agent now does nothing else until its searches have results.